`read:members` is the Enterprise Admin API key scope accepted by the custom-role endpoints for Claude Enterprise (claude.ai) organizations. It covers all three reads: listing roles with `GET /v1/organizations/rbac_roles`, fetching one with `GET /v1/organizations/rbac_roles/{rbac_role_id}`, and listing what a role grants with `GET /v1/organizations/rbac_roles/{rbac_role_id}/permissions`. These calls work with an organization-level key. A key holding the read-only `read:org_audit` scope can call them as well.